During code review, a string literal holding a Claude API key is a mistake to flag. Keys embedded in code can leak, and a leaked key leads to HTTP 401 responses with the error type `authentication_error`. Repeating the request does not resolve a 401. The fix is to take the key out of the code and have the application read it from an environment variable, which for the Claude API is `ANTHROPIC_API_KEY`.